What does a progress update on Claude Platform look like? Take a user who asks why logins fail after an hour. A supported model such as Claude Opus 5.6 reads `auth.py` with a `read_file` tool and learns that tokens last 3,600 seconds. Its progress update, a short note between the two tool calls, says that tokens in auth.py last an hour and that it is checking whether session.py refreshes them. The `read_file` call on session.py follows. Showing the note takes a beta Messages API display setting.